**Administrative tasks and the Ruby SDK versions that support them**

An administrator signing organization members out everywhere through the Anthropic Ruby SDK relies on 2.6.0, released on 2026-11-05. Updating a workspace's rate limits through the Admin API arrived on 2026-10-20 in 1.81.0. Admin API telemetry destinations, and an endpoint for testing one, arrived on 2026-10-14 in 1.79.0. For listing workspaces, filtering by ID uses `ids`, added on 2026-11-04 in 2.5.0, while the `include_default` parameter dates from 1.77.0 on 2026-10-07.